**Track running calls to decide when the agent is done**

To know when an agent with slow tools has finished, check whether any tool call is still running. An application on the Claude API that answers a load-test call with a running result owes Claude the outcome, whatever the latest response looks like. Claude can reply in text, call nothing, and hand the turn back while the test continues. Stopping at that moment would strand the outcome. For this reason, a loop that uses async tools doesn't take a `stop_reason` of `end_turn` as its exit condition.